**Finding out why a message thread refused a feature**

Five causes have their own label when the Claude Messages API rejects a message thread request (beta, `thread` parameter) as `thread_unsupported_request`. Sending over 4 cache breakpoints gives `cache_control`, and unsupported compaction or context management gives `context_management`. Setting `fallbacks` in an organization that can't combine it with threads gives `fallbacks`. HIPAA readiness gives `hipaa`, and Inference hooks give `inference_hooks`. Only one cause is reported even if several apply. New labels may appear, and for an unknown one the client should drop `thread` and send the whole conversation. The label is in `error.details.unsupported`, which isn't always present.